`waypoints/02_protocol_metadata.json` is updated by Claude after the operations file is written in Step 4 of the clinical trial protocol skill from Anthropic's `anthropics/life-sciences` repository. The instructions list five changes: set `step_4_status` to "completed", add entries to the `sections_completed` array, change `protocol_status` to "sections_complete" (final concatenation still pending), add a `waypoint_files` object that tracks the protocol section files, and update the notes. The two status fields then read:

```json
"protocol_status": "sections_complete",
"step_4_status": "completed"
```